The remove-group-member request, `DELETE /v1/organizations/rbac_groups/{rbac_group_id}/members/{user_id}`, ends one person's membership in a Claude Enterprise group and leaves their organization membership in place. It requires an Enterprise Admin API key with `write:rbac_groups`. The Admin API responds 404 if the user is not in that group, and 400 if the group is a `scim` group managed by the identity provider. Success looks like this:

```json
{
  "rbac_group_id": "rbac_group_01UvWxYzAbCdEfGhIjKlMn",
  "user_id": "user_01AbCdEfGhIjKlMnOpQrSt",
  "type": "rbac_group_member_deleted"
}
```